`effort` and `budget_tokens` belong to different Haiku generations on the Claude API. Claude Haiku 5.5 takes `effort`, with levels from `low` through `max` and a default of `medium`, and its only thinking mode is adaptive. Sending it `budget_tokens` produces a 400 error. Claude Haiku 4.5 is the reverse case: it uses manual extended thinking configured with `budget_tokens` and has no `effort` parameter. Both models are currently served.